**Avoiding sign-in failures with Workforce Identity**

People in an organization that uses Workforce Identity could be locked out of signing in to Claude Code if they updated before their admin completed one step. The step, announced with version 2.1.345 on December 10, 2026, was to register a redirect address with the identity provider ahead of the update. The address in question is the one ending in `/gateway-sign-in/callback`.